The Skills row in Claude Code's `/context` output reports how large the skill listing is after its character budget has been applied. The skill listing is the set of skill names and descriptions loaded into context, so the number in this row matches what the model receives. Versions before v2.1.196 behaved differently: the row counted the full text of every description and could show a value several times larger than the configured budget.